**How can my CLI show friendly messages instead of tracebacks when a stream fails?**

*Hi! Small Python tool that streams from the Claude API. When the wifi drops or I get throttled, users see a wall of stack trace.*

Put the entire `with client.messages.stream(...)` block inside `try:` and give each kind of failure its own handler. `anthropic.APIConnectionError` means the connection was lost, so retry. `anthropic.RateLimitError` means you were rate limited, so wait before retrying. `anthropic.APIStatusError` exposes `status_code` for reporting.

```python
try:
    with client.messages.stream(
        model="claude-opus-5-6",
        max_tokens=64000,
        messages=[{"role": "user", "content": "Write a story"}]
    ) as stream:
        for text in stream.text_stream:
            print(text, end="", flush=True)
except anthropic.APIConnectionError:
    print("\nConnection lost. Please retry.")
except anthropic.RateLimitError:
    print("\nRate limited. Please wait and retry.")
except anthropic.APIStatusError as e:
    print(f"\nAPI error: {e.status_code}")
```